All the servers and users of a minor-league baseball recap service are in the United States, and its developer would like the model's inference to stay there as well.

Claude in Microsoft Foundry handles this with the **Region scope** setting, chosen while configuring a deployment (the model instance that you call through the API). The choices are **Global** and **Data Zone**. Selecting **Data Zone** creates a US Data Zone Standard deployment, which keeps inference within the United States.

One condition applies: **Data Zone** is for deployments hosted on Azure. So under **Model version settings** she selects a version labeled Hosted on Azure, then picks **Data Zone**. Hosted on Anthropic supports Global Standard only, which rules out Claude Opus 5.6, a model hosted on Anthropic only. Inference geography pricing is worth checking first.